# Prompt review: three ways to fill in one template

The Claude Academy course AI Fluency for Scientists (beta) gives this literature-review prompt for Claude:

```text
I'm a [your role] and my work focuses on [your research area]. Search for credible sources that show how people have used AI to transform how they work. I want peer-reviewed studies and reports from serious institutions, not blog posts or marketing.

Give me a table: what they did, what evidence there is that it worked, and a link.
```

Only the first sentence differs among these drafts.

**Draft A**

> I'm a biologist and my work focuses on cancer.

*Not enough.* Screening, drug discovery and bench research all fall under "cancer," and Claude cannot tell them apart here. It may not bring up the most helpful material.

**Draft B**

> I'm a third-year postdoc in an academic lab and my work focuses on why ER-positive breast tumors stop responding to tamoxifen, using 12 patient-derived organoid lines imaged every 6 hours on a spinning-disk confocal and segmented in CellProfiler, which is slow, so I think deep-learning segmentation is where AI would help most.

*Too much.* Every included detail receives weight from Claude, from the line count to the closing guess. That can bias the search and make the results too narrow.

**Draft C**

> I'm a postdoc in an academic lab and my work focuses on why breast tumors stop responding to hormone therapy, using patient-derived organoids and live imaging.

*Just right.* The question (lost response to hormone therapy), the model system (patient-derived organoids) and the method (live imaging) are all present. Claude can assess what is relevant and still find something the writer wouldn't have searched for.